**One working folder for Google Ads, Meta and GA4 exports**

A Claude Cowork working folder, the local folder that Cowork reads from and writes to, can hold exports from several platforms side by side, for example `google-ads-export.csv`, `meta-ads-export.csv` and `ga4-conversions.csv`. With Google Ads, Meta and GA4 data in one place, the analysis joins spend to conversion across platforms. The user does not have to stitch the CSVs together first.